**Languages where one extra package is enough to print Claude spans**

In four languages, an application new to the OpenTelemetry SDK adds just one package beyond the Anthropic SDK install to print spans (records of SDK requests and tool runner tool uses) on the console. Those languages are C#, PHP, Ruby and Python:

```bash
# C#
dotnet add package OpenTelemetry.Exporter.Console
# PHP
composer require open-telemetry/sdk
# Ruby
bundle add opentelemetry-sdk
# Python
pip install opentelemetry-sdk
```

The C# package is named after the console exporter, `OpenTelemetry.Exporter.Console`.